The "SDK Selection Guardrail" is the last step of the UI Toolkit runbook in the partner-built Zoom plugin for Claude, kept in the anthropics/knowledge-work-plugins repository. It separates two Zoom options by what the project needs. The UI Toolkit is the choice for a low-code, prebuilt Video SDK UI. The raw Video SDK is the choice for full custom rendering and control.